**Someone described my setup as "multicomputer." I just have `claude-opus-5-6` with the code execution tool and a REPL tool I wrote myself. What does the term mean, and should I care?**

It means Claude has two separate places to run code. The code execution tool runs in Anthropic's sandboxed container. A client-provided tool that also executes code, such as your custom REPL or a Bash tool, runs in an environment that you control.

It's worth caring about, because in this arrangement Claude, including `claude-opus-5-6`, can sometimes use the wrong tool or act as if the two environments share state. The remedy is a system prompt that spells out the distinction: what each tool is for, and that variables, files and state do not persist between the environments.